**Why one tool prompts for approval and another does not**

In the Claude Agent SDK for Python, a custom tool that only reads, such as an expense policy lookup, runs by default without asking. A tool that writes files or runs shell commands asks the user first, unless the mode is `"acceptEdits"` or `"bypassPermissions"`. The Claude Cookbook's guide to migrating from the OpenAI Agents SDK (March 9, 2026) assigns these roles to two settings: availability comes from the allow-rule `allowed_tools`, and the need for approval is governed by `permission_mode`.